FPGA synthesis is slow, and a chip design assistant carries a large cached prompt of constraints. After each long run, the next request finds the cache gone.

The assistant uses async tools on the Claude Messages API. Claude calls the wait tool when it has nothing else to do, and the application leaves that call unanswered until synthesis finishes. No request is open in between, and a wait that outlasts the prompt cache's lifetime loses the cache.

To keep it, the application sends the previous request again before the cache expires, with this setting:

```json
{ "max_tokens": 0 }
```

The previous request is the one that Claude answered with the wait call, so the response containing that call isn't part of the resend. Some requests can't use `max_tokens: 0`, and the developer should confirm that this one is eligible before relying on the method.